**An empty repository list on a new agent**

*`default_source_urls` is empty, so the agent was created with no repos, right?*

Not necessarily. On a `ccr_agent_created` activity, which the Claude API's compliance feed (`GET /v1/compliance/activities`) records when a Claude Code agent is created, check `omitted_source_url_count` as well. That number counts the default repository entries that were left out of `default_source_urls` because they could not be safely rendered as a credential-free URL. The two fields are read together:

- An empty list with a count of zero means the agent was created without any default repositories.
- An empty list with a non-zero count means repositories were granted but could not be displayed.

Only the first combination supports the conclusion that the agent had no default repositories.